**What's the top-level shape of the response when I list an environment's work? I need to know what to parse.**

The Claude API's beta List Work Items endpoint, `GET /v1/environments/{environment_id}/work`, returns an object of type `BetaSelfHostedWorkListResponse`. It has two fields. `data` is an array of `BetaSelfHostedWork` objects, one per work item. `next_page` is a string or null, and when it is a string it serves as the opaque cursor that you pass in the `page` query parameter to fetch the next set of results.

So the response is a wrapper object, not a bare array: read the items from `data`, and make sure your parser tolerates a null in `next_page`.